The search on Claude Tag's **Claude's connectors** tab finds a federated connection, meaning a connected gateway, AWS role, Google Cloud identity, or authorization server, by its name or by its host. The connection also has a row in the connector's **Access from** table. In that row, the **Credential** column shows which type of connection it is.